After printing one GitHub Actions token, a developer on a hiking-trail guide planned to copy the start of its subject string and admit any job whose subject begins the same way.

That shortcut is `subject_prefix`, and a federation rule in the Claude Platform Admin API should avoid it for GitHub, which writes the `sub` subject in several formats. The rule decides which tokens can be exchanged for access, and it should match claims (named values in the token). The argument to Python's `client.beta.organization.federation.rules.create` looks like this:

```python
match={"audience": "https://api.anthropic.com",
       "claims": {"repository_id": "<repo-id>", "repository_owner_id": "<owner-id>",
                  "ref": "refs/heads/main", "event_name": "push"}},
```

Removing `event_name` is unsafe, because outsiders can start some other events on main. The branch also has to be protected, since any job started by a push to main matches. The call needs an `org:admin` OAuth token.